**Q: My query dataset and my saved scVI reference model barely share any genes, even though I expected them to match. What's going on?**

The scArches reference in the scvi-tools skill of Anthropic's bio-research plugin attributes a gene mismatch to different gene naming. One dataset may label genes with Ensembl IDs while the other uses gene symbols. The fix it gives is to convert the gene IDs between Ensembl IDs and symbols, in whichever direction makes the query agree with the reference. scArches maps new query data onto a pre-trained reference model, and the query genes must match the reference genes. This check shows the overlap:

```python
reference_genes = reference_model.adata.var_names
query_genes = adata_query.var_names
common_genes = reference_genes.intersection(query_genes)
print(f"Overlap: {len(common_genes)}")
```